The Claude Cookbook's context engineering example (published March 20, 2026) changes its tool-result clearing settings when compaction is also active. Clearing (`clear_tool_uses_20250919`, beta `context-management-2025-06-27`) replaces old tool results with placeholders, and compaction (`compact_20260112`) summarizes the conversation. The clearing-only run uses a 30K trigger with `keep=4`. The run combining clearing, compaction and memory uses a higher trigger and `keep=6`, so that clearing and compaction split the work.